# Runbook: changing a session's agent after it stalls at the budget

**Applies to:** Claude Managed Agents sessions (beta, `managed-agents-2026-04-01`) with dynamic workflows on. A workflow run is a server-side execution of a multi-agent program that the agent wrote.

**Situation:** The session is `idle` with `budget_reached`, its runs are paused, and you want both a higher budget and a different `agent` configuration.

**Do not combine the two changes.** An update to the session's `agent` returns 400 with `error.details.error_code: "workflow_run_open"` while any run is open, and paused runs count. If `budget` travels in that same request, it is rejected along with the rest.

**Steps**

1. Raise or remove the budget in a request without `agent`. The amount is in cents, so "500" means $5. If the session's usage includes a model with no list price, only removing the budget resumes the runs. Until this step is done, a `user.message` fails with 400.
2. Expect the runs that the budget paused to resume. Runs that an interrupt had paused as well stay paused.
3. Choose how the runs end:
   - To abandon them, send a `user.message` asking the agent to stop its runs. Each stopped run reports `result` `{"type": "stopped"}`.
   - To let them finish, send a `user.message` asking the agent to continue its runs if you interrupted earlier, because they might be waiting for it.
4. Wait until you hold a `workflow_run.status_ended` for every run.
5. Send the `agent` update.

**Note on the underlying agent:** You can update it at any point while runs are open, and the request is accepted. The session holds its own copy, so that update doesn't replace step 5.